What should a restaurant-menu translation service do with a finished table of pass rates and mean costs at three reasoning depths? Its developer produced the table with an effort sweep on the Claude API, replaying the same menus at each `output_config.effort` level on one model that exposes an effort parameter.

The curve takes one of three shapes. Flat means the lower setting does this workload's work. Steep means the higher setting earns its cost, now shown by a measured number. Mixed means particular tasks flipped, and the developer names them.

Flipped tasks are candidates for two levers. One runs everything at a low setting and re-runs only failures at a higher one, which needs a usable failure signal such as a validator. The other raises effort only on user turns that need it. Gaps of a task or two on single runs are noise.